The month-end-prep skill in Anthropic's Small Business plugin has a fallback for when QuickBooks is not connected. Claude asks the owner for two separate exports: the Profit & Loss report and the Transaction Detail by Account report. One file will not carry both, and the skill notes that asking for "a QB export" gets only one of them and forces a second round trip.